The "Ask Claude" intent of Claude for iOS, which sends Claude a question or task without opening the Claude app, also works as a building block in the iOS Shortcuts app. Within a shortcut, a user can chain multiple "Ask Claude" actions together, combine Claude's capabilities with other apps and actions, create automated workflows, and process Claude's responses in various ways. This is available on iOS 18 and above, and messages sent through the intent count toward the overall usage limit.